**Bill too high, answers fine. Wrong tool?**

*Claude app. Quality is where we want it, spend and response time aren't. Does `/claude-api hillclimb` apply?*

It applies. Hill-climbing is the loop of running a fixed eval, reading failures, changing the code and rerunning, and its purpose is to move a number you care about. Usually that means pushing the quality score up, but just as often the goal is bringing cost or latency down. Such a target comes with a condition: quality has to hold while the other number falls. A cheaper or faster version of your app counts as progress only if its quality score on the eval is maintained.